A water utility's leak-analysis assistant has Claude load meter readings, clean them and compute anomalies by running code. The developer prepends the same loading and cleaning steps to each run, and would like the interactive session's state to carry over instead.

The fit is version `code_execution_20260120` of the code execution tool. As reported on June 18, 2026, this was the version that added REPL state persistence, where a REPL is an interactive code session. It was also the minimum version for programmatic tool calling, so a later move to that feature would need this version at least.

Model support had limits. The version was available on Claude Fable 5, Claude Mythos 5, Claude Opus 4.5 and newer, and Claude Sonnet 4.5 and newer. After confirming the assistant's model, the developer sets the tool's `type` to `code_execution_20260120`; no beta header was required.